**Having read a few Claude Managed Agents snippets, I still can't tell what an "agent" actually is as an object. What does it hold, and why does the response include a version?**

Think of it as saved configuration. The agent object carries `model`, `system` and `tools`, and it is both reusable and versioned, so `client.beta.agents.create` hands back `agent.id` and `agent.version`. A session can cite both. A minimal TypeScript call supplies `name`, `model` and `tools`:

```typescript
const agent = await client.beta.agents.create({
  name: "Refactor Helper",
  model: "claude-opus-5-6",
  tools: [
    {
      type: "agent_toolset_20260401",
      default_config: { enabled: true, permission_policy: { type: "auto" } },
      configs: [
        { name: "web_fetch", enabled: false },
        { name: "web_search", enabled: false },
      ],
    },
  ],
});
console.log(agent.id, agent.version);
```

With the `auto` permission policy shown, a tool call can pause for approval. Answer `deny` if nobody is watching the run, and never `allow` every paused call.